**Q: I set up a slash command for my Zoom chatbot, and I figured it would just show up no matter which Zoom account I log in with to test. That's how it works, right?**

No. Zoom Team Chat slash commands for the Chatbot API are account-scoped, according to the team-chat skill of the Zoom plugin, a partner-built Claude plugin in Anthropic's knowledge-work-plugins repository. The skill's slash-commands example lists this as a pitfall and puts it this way: "Commands are account-scoped; make sure you're testing in the right account." Before testing a command such as `/yourcommand`, check which account you are signed in to and confirm that it is the correct one.